A copywriter who joined a marketing agency on Monday cannot get into Claude with her Microsoft account, although her teammates can. The agency's administrator, Ben, realizes that he never added her to anything Claude-related in the directory.

With Microsoft Entra ID as the identity provider for Claude single sign-on (SSO), access depends on assignment. Only people and groups assigned to the Claude application in Entra are provisioned and allowed to sign in through SSO. Having an account in the directory is not enough.

Ben opens the Claude application under **Enterprise applications** in the Entra Admin Center, goes to **Users and groups**, and assigns the copywriter. He could assign a group there instead, since the page accepts both. This step is part of the setup for Team plans, Enterprise plans, and Console organizations with a parent organization.